A Ruby app for a bike shop answers repair questions with Claude. Most of its conversation history is plain hashes, but one module builds message objects, and the developer wants to know how much the upgrade will touch.

Version 2 of the Claude API Ruby SDK, which uses API version `2026-10-21`, leaves messages written as hashes alone:

```ruby
{ role: :user, content: "Hello, Claude" }
```

The change concerns the object form. `Anthropic::MessageParam` is now a union, meaning that a message is one of several classes, with one class per role: `Anthropic::UserMessageParam`, `Anthropic::AssistantMessageParam` and `Anthropic::SystemMessageParam`. In beta, `Anthropic::Beta::BetaMessageParam` is likewise a union of its own three classes. The hash code can stay as written, and the review belongs in the module that builds or inspects instances.